**Presenting partial summaries to Claude as truthful sources**

After each chunk of a long legal document has been summarized, Claude needs to know how to treat the partial results. Anthropic's Python example says that they are chunked summaries of multiple related documents, and asks Claude to combine these summaries "from different truthful sources into a coherent overall summary". It also names the key aspects to focus on, built with `"\n".join(details_to_extract)`. The partial results are concatenated with an empty separator and wrapped in `<chunked_summaries>` tags:

```python
f"""<chunked_summaries>
{"".join(chunk_summaries)}
</chunked_summaries>"""
```